**If Claude's script runs inside a container with programmatic tool calling, my server is out of the loop and the calls are basically free, correct?**

That isn't how it works. With programmatic tool calling on the Claude API, the model writes one script that makes its tool calls from a code execution container, but every call the script makes still travels out to your code and back. What goes away is the model being sampled between calls and reading each full result. There is also a fixed overhead: the container has to start, and the model has to write the script. Those costs are why the feature pays off on jobs with many calls or large results, and not on a few calls with small results.